**First time with the preserved-thinking migration scripts. What do I need to install, and how do I know the check is even active?**

Nothing beyond Python 3: `drop_block_probe.py` and `prefix_diff.py` are both dependency-free. Credentials are needed only for the probe's live modes, and neither script prints them.

The check in question is the Claude API's preserved-thinking check, which on models such as Claude Fable 5.2 and Claude Haiku 5.5 matches each `thinking` block against the system prompt, tools and messages before it. To confirm it is running, use the probe's self-test:

```
drop_block_probe.py --self-test
```

It is a three-request proof, and it exits non-zero when the check is not running.